Contractors use a construction-estimating tool whose agent runs on Claude Opus 4.8 (`claude-opus-4-8`). A fallback list in its config names Claude Opus 4.6, Sonnet 5 and Haiku 5.5 as mid-task guides, and every entry produces a `400 invalid_request_error` naming two models.

The request uses the Claude API's advisor tool (beta, header `advisor-tool-2026-03-01`): the executor in the Messages API's top-level `model` field consults an advisor set inside the `advisor_20260301` tool definition. The error means the pair is invalid, since none of those three can advise an Opus 4.8 or Opus 4.7 executor.

Both executors accept the same thirteen advisors:

- Mythos and Fable 5.2, 5.1 and 5
- Opus 5.6, Opus 5.5 and Opus 5
- Opus 4.8 (`claude-opus-4-8`) and Opus 4.7 (`claude-opus-4-7`)
- Sonnet 5.6 and Sonnet 5.5

Rebuilding the fallback list from these, for example with `claude-sonnet-5-5`, gives valid pairs.